**503 from a failed request hook**

A 503 is what Claude Code's self-hosted Agent Proxy answers when its request hook, the `request` executable, gives no valid answer. That covers an exit code other than 0, 2, or 3, termination by a signal, exit 3 with no output, and no exit within the timeout. When the timeout is reached, the proxy kills the hook's process group. The request does not fall back to Anthropic's check in any of these cases.